Claude Academy's recommended prompt for forecast scenarios asks Claude to rebase a driver model, extend it, run three cases and explain them. Copy it into Claude as written:

```
Pull the latest actuals into the driver model, extend it through the next four quarters, and run base, upside, and downside scenarios. For each scenario list the assumptions you changed and by how much, then write a one-page memo explaining what drives the difference between them in plain English for the leadership review.
```

The result is an extended model, three scenarios with their changed assumptions, and a memo.